**On Claude Platform, my workspace shows "Not copied to your storage" for Safety Cases and Transcripts. What does that mean, and do we still get Safety Cases somehow?**

**Not copied to your storage** means that Anthropic doesn't copy Transcripts (readable prompts and responses) or Safety Cases to your storage. It relates to the **Safety Case and Transcript storage** setting of Enterprise Frontier Safeguards (beta), which is optional on Claude Platform.

With no bucket under that setting, your team receives Safety Cases only if your organization has access to the Safety Cases API. Without that access or a bucket, the cases don't reach your team.